# Configuration Review: Draft Role for an Engineering Team on Claude Enterprise

An admin submitted this plan for a custom role:

```text
Role: Engineering
Connectors: Jira = Blocked, so members can search but not edit
Claude Code: no change expected from enabling connector permissions
Managed Settings: the role's grants will replace them
Models: cap effort once for the whole role
```

**Jira line.** "Blocked" hides the whole connector from members with the role. Like "Always allow" and "Needs approval," it applies to every tool on the connector. The fourth option on the Connectors tab, "Custom," is the one that sets tools individually, so use it and leave `search_issues` available.

**Claude Code line.** The expectation is wrong. Enabling connector permissions also applies the organization-wide tool policy to Claude Code, for all members and not only this team. It can narrow tool access there and can never widen it. If Claude Code is widely deployed, go through the policy before enablement.

**Managed Settings line.** Role grants don't replace Claude Code Managed Settings. The two compose by most-restrictive, so a connector permission can't loosen something that Managed Settings restrict, and Managed Settings can't loosen a stricter connector permission.

**Models line.** The effort cap is set per model. On the role's Models tab, click the gear icon next to a model and choose the highest level that the role may select, then repeat for each model that needs a cap.

Verify connector permissions and model access after members are migrated to the "Custom" role.